A Files API `file_id` can be referenced in a Claude Messages request on any model that supports the type of file it identifies. For images, that means all current Claude models. For PDFs, and for other file types used with the code execution tool, model support is documented separately with the PDF feature and the code execution tool.